**I ran my Claude Agent SDK container twice and it had no idea what I asked the first time. Shouldn't the second `docker run` pick up the conversation?**

It won't in ephemeral mode. There, each `docker run` opens a fresh session, where a session means one conversation: the prompt history, tool calls and results that the SDK writes to disk. One-shot containers therefore cannot hold a conversation.

A chat-shaped agent needs a process that stays alive, accepts follow-up messages, and resumes the correct session for each one. The Claude Cookbook recipe "Hosting your agent" names this setup Tier 1b, or hybrid, and implements it for its Python research agent with a small FastAPI server, `hosting/server.py`. That server has no auth of its own and leaves authentication to a gateway.